**Our worry is prompt injection in Claude Code and Cowork, plus people hooking up sketchy MCP servers. Is there a security vendor that covers that?**

Pluto Security targets those problems. Its integration is built on the Claude Compliance API, the interface security platforms use to monitor Claude activity, which is available to Claude Enterprise plans and Claude Platform customers. Pluto gives real-time visibility and enforcement across Claude Code, Cowork, and Office Agents. It watches agent activity, detects risks like prompt injection and sensitive-data exposure, and identifies malicious ecosystem components. On the enforcement side, it applies policies to agent actions, MCPs, connectors, and tool usage. On Claude Enterprise, only your organization's Primary Owner can enable the Compliance API.